**Q: Has Anthropic written anything on how to organize tasks when several AI agents work together?**

Yes. On March 5, 2026, Anthropic published a Claude Platform article titled "Common workflow patterns for AI agents—and when to use them". It offers practical guidance on structuring agent tasks with three common workflow patterns, which it calls sequential, parallel, and evaluator-optimizer, and it lays out the tradeoffs and benefits of each. The article also gives guidance on when each pattern fits and how to combine them. Its starting point is that AI agents make decisions autonomously and that workflows are the way to bring structure to that autonomy.